A career changer named Ibrahim installed Claude Code last weekend and has been learning by trial and error between shifts at his current job. He has no training budget and no fixed hours for a class, but he would like something more structured than guessing.

Claude Academy suits him. Found at https://academy.claude.com/, it offers free, self-paced courses, so cost and timetable are no obstacle. Two of its courses are about Claude Code, Anthropic's AI-powered coding assistant:

- "Claude Code 101" at https://academy.claude.com/courses/claude-code-101
- "Claude Code in Action" at https://academy.claude.com/courses/claude-code-in-action

Because the courses are self-paced, Ibrahim can work through them whenever a shift ends early. Alongside Claude Academy, the Claude Code Quickstart guide walks through a first real task, from exploring a codebase to committing a fix.